**Where Claude for Word needs a human check**

*Claude in Word redrafted my contract nicely. Can I send it straight to the other side?*

Have a person review it first. Claude for Word is not recommended for final client deliverables or counterparty sends without human review. Three other uses are also not recommended:

* Litigation filings or audit-critical documents without verification.
* Replacing legal or financial judgment.
* Documents containing highly sensitive or privileged data without proper controls.

For your contract, tracked changes mode makes the review practical: Claude's edits land as tracked revisions in Word's native review pane, where you can accept or reject each one before the document goes out.